**Interview question with a model answer: "Caching is on and the Claude bill is still too high. What next?"**

*A strong answer:*

"Once the levers that cut spend at equal quality are used up, what remains on the Claude Platform are tradeoffs. They move the workload along the cost-to-intelligence frontier, giving up some of one to get the other. The list is model choice, effort, output caps and session budgets, an elapsed-time clock, and multimodel architectures. Model, effort level and architecture are chosen per request, so I don't need one setting for the whole product.

If quality is currently fine, my first experiment is lower effort on the model we already run. If scores then slip, I put effort back. If quality was short and effort had never been lowered, I would try the next tier up at its default effort."

*Follow-up: "Why not just take the model with the cheapest tokens?"*

"Token price isn't the basis for comparison; cost per completed task is. The same applies to new versions. In Anthropic's coding tests most upgrades cost less per solved task, yet a newer model can push cost per task up or down, so I'd run it on our own tasks before switching."

*Follow-up: "Product also wants runs to end sooner."*

"Then I'd tell the model that time matters and show it the elapsed time. Anthropic's internal tests saw 7% to 47% less time, and it cost a few points of score. Those results are directional, so I'd confirm both the time saved and the score lost on our workload."

*What the interviewer listens for:* one lever matched to one symptom, the cost of each lever stated, and a plan to measure.